Work begins on receipt when a Claude Managed Agents session (beta) is given an outcome, the description of a finished result plus its grading rubric. A developer who has just asked for a DCF model in .xlsx this way does not have to add a user message event telling the agent to go ahead. The single event that is enough to set the agent working is `user.define_outcome`.